"Since We Last Met" is part 3 of the `/pre-meeting` template in Anthropic's Claude for Financial Advisors plugin. A table lists open action items from the last meeting with an assignee, either advisor or client, and a status. The status reads "unknown — pending CRM" unless the customer relationship management (CRM) system confirms the item done. Below the table come notable correspondence, each entry dated and noting any open request, and custodian alerts that need a reply or are marked urgent, shown with masked account numbers. The alerts line is omitted when no custodian is connected.